**Q: I'm nervous about letting an AI add a slide to a presentation I spent days formatting. Will the new one stick out, and will I need to retype numbers from my other slides?**

Claude for PowerPoint handles both concerns when it adds a slide to an existing deck. It matches the fonts, colors, and spacing used in the rest of the presentation, so the addition fits into the flow. It can also pull data from your existing slides and organize the content into a structured format. Take a fintech assessment that mentioned AI in several places with no dedicated slide: Claude drew the growth data from the slides already there and arranged the AI application areas into a structured format on the new slide.